**`sslmode=verify-full` and `require_auth=scram-sha-256`**

`sslmode=verify-full` and `require_auth=scram-sha-256` are database connection string options that protect against an impostor host collecting your database password. When upgrading self-hosted Claude Managed Agents to 0.20.0, check that every connection string that uses a password has one of them:

```
sslmode=verify-full
```

```
require_auth=scram-sha-256
```

The second option works only if your database and any pooler support SCRAM authentication. The Docker Compose stack's own connection string needs no change.